`ServerlessSpec`, imported from the `pinecone` Python package (pinecone-client 3.1.0), is an index specification: it defines the cloud provider and region where a Pinecone index is deployed. In "Claude RAG agents with LangChain v1", a Claude Cookbook tutorial from March 14, 2024, it is set to the `aws` cloud and the `us-west-2` region. The object is saved as `spec` and later handed to `pc.create_index`, the Pinecone client's index creation call, through the argument `spec=spec`.

```python
from pinecone import ServerlessSpec
spec = ServerlessSpec(cloud="aws", region="us-west-2")
```